**How an Anthropic-hosted cloud session gets its auto mode checks**

Choosing **Cloud** in the desktop app, or launching from the mobile app or the web, can start a Claude Code cloud session in an Anthropic-hosted environment. In auto mode, a session started that way asks the server to judge the actions that need review, and the plan makes no difference. If a cloud scheduled task started the session, whether it asks depends on Anthropic's rollout. The name for having the server do this check is server-side classifier review.